A bike-share support agent on the Claude API keeps quoting the wrong late-return window. The proposed fix is a single sentence stating the real window. A teammate objects that one line is too slight to deserve a full eval run and suggests padding it into a broader prompt overhaul.

In hill-climbing, where each round changes the app and reruns a fixed eval, a change is judged by its effect and not by its diff length. One missing fact, a new tool or a different `effort` setting can be the whole fix.

The test to apply is whether the expected gain clears the noise floor, the score movement the eval shows by chance. If enough cases fail because the window is missing from the prompt, that one sentence fixes the root cause and earns the round. Extra text adds nothing to its measurability.